**When a background job runs out of time in an unattended Claude Code session**

A background Bash or PowerShell command in an unattended Claude Code session, for instance a CI job or a non-interactive `-p` run, has a time limit. Once the command reaches it, Claude Code stops the process. Claude can then restart the same command with a larger `timeout` value. The message that marks this event reads `Background command "<description>" was stopped after reaching its background time limit`.